**I have tool use working with Claude on Vertex AI for one tool. What do I have to change to add another?**

Three things, provided your core tool-handling code is already in place. The Python code in the Claude Academy course on Claude with Google Cloud's Vertex AI follows this pattern:

1. Add the new tool's schema, the definition that tells Claude about the tool, to the `tools` list in `run_conversation`, the function that drives the conversation.
2. Add a case for the tool in `run_tool`, the dispatcher that maps a tool name to a Python function.
3. Implement the tool function itself.

For a tool named `set_reminder`, step 1 adds `set_reminder_schema` to the list, and step 2 adds this branch to `run_tool`:

```python
elif tool_name == "set_reminder":
    return set_reminder(**tool_input)
```

Step 3 is writing `set_reminder`.